# Decision guide: what must change before switching to Claude Mythos 5.2?

Answer these questions for Messages API code that currently calls `claude-mythos-5-1`.

**Does your organization have access?** Claude Mythos 5.2 is Claude Fable 5.2's counterpart for organizations that Anthropic has verified through programs such as the Cyber Verification Program. Confirm access first, and only then set the model to `claude-mythos-5-2`.

**Do you send `computer_20251124`, the earlier computer use tool?**

- On Amazon Bedrock, it still works with Claude Mythos 5.2 and Claude Fable 5.2.
- On any other platform, both models return a 400 error for it. Replace it with the `computer_toolset_20260801` toolset and adapt your agent loop.

**Do you use the advisor tool?** This beta tool pairs an executor model with an advisor model that must be at least as capable.

- With Claude Mythos 5.2 as executor, the advisor's `model` has to be `claude-mythos-5-2` or `claude-fable-5-2`. The same two choices apply to a Claude Fable 5.2 executor.
- An advisor left on Claude Mythos 5.1 or Claude Fable 5.1 causes a 400 error.

**Does your code modify `system`, `tools`, or earlier messages between requests?** Such edits fail the prefix check once the thinking blocks that follow them are sent back, and Claude Mythos 5.2 responds with a 400 error.

- If so, test for these failures against `claude-mythos-5-2`.
- On Amazon Bedrock, treat the error as a breaking change relative to Claude Mythos 5.1.

The last two questions interact. A new advisor `model` is an edit to `tools`, so introduce it in new conversations.